Volunteers in a long follow-up study move house, change phone numbers and forget appointments, and the research nurse helping to plan one wants the protocol to say how the team will keep people coming back. The NIH/FDA protocol template in Anthropic's Clinical Trial Protocol skill, a Claude Code skill for drafting preliminary phase 2 or 3 protocols, covers this in Section 5.5, "Strategies for Recruitment and Retention." If the study requires long-term participation, the template suggests describing the procedures that will be used to enhance participant retention. Its examples are multiple methods for contacting participants, visit reminders and incentives for visit attendance. Because her study meets the long-term condition, she writes down which contact methods, reminders and attendance incentives the team will use, placing them in Section 5.5 or in the manual of procedures (MOP).